**Q: Script needs to check whether Claude Code is logged in before running. Best way?**

Call `claude auth status` and test its exit code. The command exits with code 0 if you are logged in and with code 1 if you are not, so a shell conditional works without parsing anything:

```bash
if claude auth status; then
  claude -p "explain this function"
fi
```

By default the command prints the authentication status as JSON, which suits a script that wants the details. When you are checking by eye, add `--text` to get human-readable output:

```bash
claude auth status --text
```